**Which tools does the pdf-viewer plugin's view-pdf skill work with?**

Three tools. In the view-pdf skill, part of the pdf-viewer plugin in Anthropic's anthropics/knowledge-work-plugins repository, they divide the work like this:

- `list_pdfs` takes no arguments. It lists the local PDFs that are available and the local directories that are allowed.
- `display_pdf` opens a PDF in the interactive viewer.
- `interact` carries out all follow-up actions after `display_pdf`, including annotating, navigating, extracting text or screenshots, and filling forms.

Once `display_pdf` has put a document on screen, every later step on that document goes through `interact`.